**Question:** Quick one: an old runbook of ours says "check the Anthropic Help Center at support.anthropic.com." A colleague says it goes by another name these days. What should the runbook say?

**Answer:** Change the line to "Claude Help Center" and point it at support.claude.com. Anthropic renamed the Anthropic Help Center on September 16, 2025, moving it from support.anthropic.com to support.claude.com. The change was one piece of unifying Anthropic's developer offerings under the Claude brand, which renamed the Console and the documentation on the same day. Only names and URLs were affected, so any runbook steps that deal with API endpoints, headers, environment variables or SDKs did not need editing because of it.